The Zoom plugin's architecture guide for the Zoom Video SDK React Native wrapper offers three pieces of advice. It tells developers to centralize their event handling logic, to treat helper return codes as versioned contracts, and to guard advanced helpers behind capability checks where possible. Helpers here are the wrapper's modules, such as session, audio or transcription. The Zoom plugin is a partner-built Claude plugin published in Anthropic's knowledge-work-plugins GitHub repository.